A film festival's programming tool divides its work: one agent reads submissions from an entry platform, another drafts the screening timetable. The developer expects to hand the festival director's login to each agent separately and starts sketching code for it.

Multiagent sessions in Claude Managed Agents (beta) need no such plumbing. Vault credentials, the stored logins referenced through `vault_ids` at session creation, apply to every thread in the session. One reference is enough, shown here in the Python SDK:

```python
session = client.beta.sessions.create(
    agent=agent.id,
    environment_id=environment.id,
    vault_ids=[vault.id],
)
```

An agent authenticates with these credentials when its own definition declares the matching MCP server, where the match is made on the credential's `mcp_server_url`. The submissions agent should therefore declare the entry platform's server in its definition. If the timetable agent also has to read entries with the director's login, its definition declares that server as well.